A long agent run may lose its connection on an early turn and again much later, with many good turns between. Those scattered failures should not exhaust the retry budget of a streaming Claude tool runner (beta, TypeScript SDK), whereas repeated failures with no completed turn between them should. The retry loop gets this behavior by zeroing its counter whenever a turn resolves and by leaving through `break` after an error-free run. The reset belongs directly after `finalMessage()`:

```typescript
const message = await messageStream.finalMessage();
attempt = 0; // cap counts consecutive failures
```